Work that must happen each time a Claude Code session begins or resumes, on your own machine or in the cloud, fits a SessionStart hook, which fires after Claude Code launches. Work that is cloud-only, has to finish ahead of that launch, and can be skipped once the environment has a cached snapshot fits a setup script, the Bash script configured on a cloud environment.